# Questions and answers: message threads across SDK languages

*What is the message thread helper?*
Message threads are a beta capability of the Claude Messages API that spares a client from resending a whole conversation each turn. The helper is an SDK object that manages one thread, and using it is preferable to writing the `thread` field by hand. It supplies the beta header, creates the thread on turn one, drops `system` and `tools` from later requests and remembers all messages in memory.

*How does it look in Python?*

```python
thread = client.beta.messages.thread(
    model="claude-opus-5-6",
    max_tokens=16000,
    system="Keep replies short.",
)
thread.send({"role": "user", "content": "Hi!"})
reply = thread.send({"role": "user", "content": "How long does shipping take?"})
```

Nothing reaches the API until the first `send`, which creates the thread. The second continues it, and `reply.content` holds the usual blocks.

*And in TypeScript?*

```typescript
const thread = client.beta.messages.thread({
  model: "claude-opus-5-6",
  max_tokens: 16000,
  system: "Keep replies short.",
});
await thread.send({ role: "user", content: "Hi!" });
```

*Why is the helper missing from my SDK?*
The release may be too old. The earliest versions are Ruby 2.2.0, PHP 1.2.0, C# `Anthropic` 13.2.0, Java 3.2.0, Go `github.com/anthropics/anthropic-sdk-go/v2` v2.2.0, TypeScript `@anthropic-ai/sdk` 1.2.0 and Python `anthropic` 2.2.0. Those same floors apply to the `thread` request parameter and to the `thread` option of the tool runner.

*Does Rust have it?*
Rust developers get the `thread` parameter but not a helper, so Rust code builds the create and continue requests itself.